`anthropicaws.NewClient()` creates the Go client for Claude Platform on AWS, while `AnthropicAws` is the TypeScript client and `AnthropicAwsClient` is the C# client. All three are language versions of the same beta SDK client, which handles SigV4 request signing, the region-based base URL and the `anthropic-workspace-id` header. The install commands, in the order Go, TypeScript, C#, are:

```bash
go get github.com/anthropics/anthropic-sdk-go/v2/aws
```

```bash
npm install @anthropic-ai/aws-sdk
```

```bash
dotnet add package Anthropic.Aws
```